**Can the encryption key go in before ZDR lands?**

*I figured the ZDR copy to our new staff organization runs in the background and config changes don't matter. I'd like to add our customer-managed key today.*

Config changes do matter here. After the Verification Portal creates an internal organization (the one for your staff's Claude use) and starts copying Legacy zero data retention (Legacy ZDR) to it, three actions stop the copy if they happen before Legacy ZDR is on:

- setting up a customer-managed key in that organization
- setting up Enterprise Frontier Safeguards (EFS, a beta feature) there
- turning off Anthropic Human Review

Leave the key until Legacy ZDR is on. EFS setup, which takes place in a new workspace of the internal organization, waits for the same moment.